Code that parses Claude structured outputs should fetch each value by its key, because position is not dependable. A tool with `strict: true` can receive its input properties in any sequence, and most schemas let an optional property show up anywhere. Only one group keeps the sequence written in the schema's `properties`: the required properties of JSON outputs.